An investor who wants to compare a portfolio with its markets, see distressed assets and acquisition opportunities brought to the surface, or produce a data-rich market intelligence report will find all three tasks claimed by one plugin in the Claude marketplace. The listing that names those real estate capabilities on claude.com belongs to Yardi Matrix.